Told that vendor emails may cost no more than a set amount each, the developer of a wedding-planning tool on the Claude API starts striking out setups that land a sliver above the figure. A measured latency search, which weighs many latency changes on the project's eval, applies such a cost limit per task in a specific way.

The limit is judged on whole configurations, a configuration being one combination of model, effort and thinking. What counts is the cost per task of the configuration as a whole.

Small overshoots are read against the noise, which comes from running the current setup twice over the same tasks. A cost per task within the noise of the limit counts as within it. When the constraint is "no more than today's cost", the same reading applies.